**Keeping dev, staging and prod apart on the Claude API**

*I'm new to this. Right now our experiments and our live app all run in one place on Claude Platform. Is there a standard way to separate them?*

Yes: create one workspace per environment. Workspaces divide API usage inside a single organization while billing and administration stay centralized. A common layout has three of them:

- **Development** is for testing and experimentation, with lower rate limits.
- **Staging** is for pre-production testing, with limits that resemble production.
- **Production** carries live traffic, with full rate limits and monitoring.

Each workspace can have its own rate limits, which is what lets the three differ. Those limits can hold a workspace below the organization's limits but cannot raise them.